A language-practice chat app runs for dozens of turns, and its developer worries about paying for old reasoning on every request. His workaround deletes Claude's reasoning from every other past turn.

The Claude API already manages this. On a later user turn, sending thinking blocks back is recommended: the API keeps or strips them according to the model and bills only for the ones it keeps. Appending each response's `content` to `messages` unchanged is therefore the simplest correct design.

Trimming remains possible within limits. Leaving out earlier turns' thinking is allowed outside a tool loop, but not for a block that sits between two blocks that are kept. The alternating deletion creates exactly such gaps, so it has to go. During a tool loop, when returning tool results, every thinking block of the turn in progress is required.